Reading files, running code in a sandbox, browsing the web, and reaching outside apps all work in Claude Cowork with no plugin installed. The app connections run through MCP connectors, and Anthropic's Claude Cowork product guide describes the list of supported apps as growing. A user who needs only these four abilities has them in Claude Cowork as it comes, without adding a plugin package.